**One of the roles in our Enterprise Frontier Safeguards template has no KMS statements at all. Did the file leave something out?**

If that role's name ends in `media-erasure`, nothing is missing. In Enterprise Frontier Safeguards (EFS, in beta) customer-owned storage on Amazon S3, this IAM role is meant to have no permissions on the bucket's KMS key, and it's the only one of the seven roles without any. Through it, Anthropic lists the `media/` prefix and permanently deletes object versions under that prefix, and does nothing else. The same permissions apply to `safeguards-data/media/`.

Don't add key permissions to fill the apparent gap. After the bucket and roles are created, changing a role makes Anthropic's checks fail if they find the change.